**I've got an idea for a small business but nothing set up yet, and I've never used GoDaddy. I assume I have to register with them before the GoDaddy plugin for Claude is any use to me?**

No, you don't. According to its listing in the Claude marketplace, the GoDaddy plugin lets you begin with a business idea, see which domains are available, and explore services for getting a small business running, with no account required. You build a cart as you go, and the payment itself takes place on GoDaddy.com.